**Meta Ads Skills by PaidSync.ai: what the plugin contains**

Meta Ads Skills by PaidSync.ai is a plugin listed on the Claude marketplace for people who run Facebook and Instagram ads. It covers seven areas of Meta advertising work: account audit, creative fatigue, audience overlap, pixel and Conversions API check, campaign build, budget and bid review, and lead ads.

Each area has its own skill, so the plugin ships seven of them. Their identifiers all begin with `meta-`:

1. `meta-account-audit`
2. `meta-audience-overlap`
3. `meta-budget-bid-review`
4. `meta-campaign-build`
5. `meta-creative-fatigue`
6. `meta-lead-ads`
7. `meta-pixel-capi-check`

Alongside the skills, the plugin bundles one connector. It is listed under the name Paidsync, and it connects to `mcp.paidsync.ai`.

The connector gives the plugin one of its two ways of working. In the first, the user supplies exports from Ads Manager and the skills work from those files. In the second, the skills work live through the bundled PaidSync connector. According to PaidSync.ai's marketplace listing, the skills ask for the user's approval before any change.

An advertiser reading the listing therefore has two separate choices to make. One is which of the seven skills matches the task at hand, such as an audit, a new campaign or a check on lead ads. The other is where the data comes from, either Ads Manager exports or the live connection to `mcp.paidsync.ai`.